After a merger, a brand manager at a software company faces hundreds of files spread over Confluence, Google Drive, Slack and Gong. Only a handful can be read closely, and she wants to know how they are picked.

The discover-brand skill in Brand Voice, Tribe AI's plugin for Claude Cowork, uses triage to choose the top 5-15 sources for deep fetch, the phase in which documents are fully retrieved and analyzed. Four criteria decide inclusion. A ranked score above 0.5 qualifies a document. All AUTHORITATIVE sources, meaning official, approved brand documentation, are included regardless of score. At least one document per category is included if available, and this rule overrides the score threshold. At least one document per platform is also included if available. So even if her Gong calls all score below 0.5, one conversational item can still be fetched to represent its category.